**How do I get the second page of results from a Claude Managed Agents list call?**

*I'm new to this API. My list request returned some items, but there's no page number to increment.*

Most list endpoints in Claude Managed Agents (beta) use cursors instead of page numbers. A cursor is an opaque string that marks a position in the results. The request takes two query parameters: `limit`, the maximum number of items per page, and `page`, a cursor taken from an earlier response. The response includes `next_page`; send that value as `page` on your next request:

```
GET /v1/sessions?limit=20
GET /v1/sessions?limit=20&page=<next_page value>
```

The `page` parameter accepts either a `next_page` value or a `prev_page` value. Copy the string from the response unchanged, since it is opaque.